A hobbyist who runs a home server likes to know what each program on it sends over the network. Before adding a memory tool for Claude, she wants to learn whether it reports usage back to its makers or leans on some outside service.

The marketplace listing for Perseus Vault answers this directly. According to that listing, Perseus Vault is fully local: it never phones home, it has no telemetry, and it is air-gapped by default. Telemetry here means usage data sent back to a vendor, and air-gapped means cut off from outside networks. These are the listing's own claims, and they describe Perseus Vault itself. They fit how the listing presents the tool's construction, as one Rust binary with an embedded SQLite database and no cloud.